# How to run Claude Code from CI and scripts: changes in 2.1.119 and 2.1.120

Several Claude Code releases from April 2026 made unattended use easier. This how-to covers the parts that matter in a pipeline.

**Run `/ultrareview` without a terminal session.** Claude Code 2.1.120 (April 28, 2026) added the subcommand `claude ultrareview [target]`, a non-interactive way to launch `/ultrareview` from CI or a script. Findings go to stdout, and `--json` switches to raw output. The exit code is 0 when the run completes and 1 when it fails, so a script can branch on it:

```bash
if claude ultrareview --json > findings.json; then
  echo "review completed"
else
  echo "review failed"
fi
```

The exit code reports completion or failure, and the findings themselves are in the captured output.

**Rely on an agent's tool limits in print mode.** With 2.1.119 (April 23, 2026), `--print` mode started honoring the `tools:` and `disallowedTools:` fields in an agent's frontmatter, as interactive mode does. In that release `--agent <name>` also began applying the agent definition's `permissionMode` for built-in agents.

**Pass pull request URLs from other hosts.** Version 2.1.119 widened `--from-pr` so that it takes GitLab merge-request URLs, Bitbucket pull-request URLs and GitHub Enterprise PR URLs. The same release made `owner/repo#N` shorthand links in Claude Code's output follow the host of your git remote rather than always going to github.com.

**Expect one more variable in child processes.** From 2.1.120, Claude Code set the `AI_AGENT` environment variable for its subprocesses. Its purpose was to let `gh` attribute traffic to Claude Code.

Run `claude --version` on the build machine to confirm that it has these releases.